SEP-2596, the Specification Feature Lifecycle and Deprecation Policy of the Model Context Protocol (MCP), is a Final Process SEP created on 2026-04-17. It names three grounds on which a feature of the core specification MAY be proposed for deprecation, and meeting any one of them is enough. First, another feature has superseded it and covers the same use cases. Second, it carries a security, privacy, or interoperability risk that cannot be mitigated in place. Third, ecosystem telemetry or the consensus of SDK maintainers shows that its adoption is negligible compared with its maintenance cost.